Running AI pilots in parallel across customer experience, merchandising and operations, as part of a comprehensive transformation, is the path that Anthropic recommends to retailers whose readiness score adds up to between 32 and 48 points. That total comes from rating eight dimensions of the organization on a scale of 1 to 6. Anthropic's Enterprise AI Transformation Guide for Retail labels the 32-48 range High Readiness.